Guests at a hotel chain's lobby kiosk ask a question, stare at a blank screen for a moment and walk to the front desk. The developer finds that the model is thinking on its first call before it writes anything visible.

On the Claude API, keeping the first call from thinking gives a faster time to first token. There are three ways to do it: lower the effort, use `between_tools` on Sonnet 5.5, or turn thinking off on Haiku 5.5. The second and third options are tied to those models, so his choice depends on which one the kiosk runs.

Lower effort trades some accuracy for its speed, and thinking behavior can change between model generations. He should check the new setting against an eval built on real kiosk questions, with a quality bar set in advance.